Rafael, a solo founder prototyping an app, had quick responses running on Claude Opus 5.5 in Claude Code. He switches to Claude Fable 5.2, which also supports the speed-up on the Anthropic API, yet the `↯` icon disappears.

Fable 5.2 treats fast mode, the configuration that is up to 2.5x faster at a higher cost per token, as its own choice. Switching to Fable 5.2 turns fast mode off unless it was turned on while using Fable 5.2. Rafael turns it on by running `/fast` with Fable 5.2 as his model.

On the Anthropic API, that choice lasts across sessions until he turns fast mode off or turns it on with another model. It does not carry over if he has set per-session opt-in, the configuration that resets fast mode each session.